**Does a forked session in the Claude Agent SDK start empty, or does it carry the old conversation?**

It carries the conversation. In the Python Claude Agent SDK (session management needs `claude-agent-sdk` v0.1.51 or later), `fork_session()` copies a session's transcript into a new file, so the fork begins with the same message history as the session it came from. Message IDs are freshly remapped in the copy. You can check by reading both sessions:

```python
from claude_agent_sdk import fork_session, get_session_messages

fork = fork_session(source, directory=DEMO_DIR)
source_msgs = get_session_messages(source, directory=DEMO_DIR)
fork_msgs = get_session_messages(fork.session_id, directory=DEMO_DIR)
print(len(source_msgs), len(fork_msgs))
```

Here `source` is the original session ID and `DEMO_DIR` is the project directory. In Anthropic's session browser cookbook demo, both calls returned 3 messages.